A Claude Code user who wants help across the whole life of an Unleash feature flag can find a plugin for it in the Claude marketplace. The work it covers runs from evaluating risk, through creating flags, wrapping code in them and planning rollouts, to removing flags that have gone stale. Moving flags over from GitLab is covered as well. The plugin that packages these skills is called Unleash Feature Flags.